Choosing a hook event around tool use in the Python Agent SDK (`claude-agent-sdk`) depends on the moment you care about. To run a callback ahead of a tool's execution, use `PreToolUse`. For successful tool calls, the event is `PostToolUse`, and failed executions have their own event, `PostToolUseFailure`. At the point where a permission decision is needed, the SDK calls `PermissionRequest` hooks.

```python
tool_outcome_events: list[HookEvent] = ["PostToolUse", "PostToolUseFailure"]
```